A museum's web technician, Tomasz, needs to shelve an exhibit-guide agent that runs on Claude Managed Agents. He knows it by its display name and wonders whether to put that name in a JSON body or a query string.

Neither is needed. The beta Archive Agent endpoint of the Claude API, `POST /v1/agents/{agent_id}/archive`, has exactly one path parameter: `agent_id`, a string that is the unique identifier of the agent to archive. The ID goes straight into the URL. Agent IDs look like `agent_011CZkYpogX7uDKUyvBTophP`, the value in the `id` field of an agent object, which is separate from its `name` field.

```bash
AGENT_ID=agent_011CZkYpogX7uDKUyvBTophP
curl https://api.anthropic.com/v1/agents/$AGENT_ID/archive \
    -X POST \
    -H 'Content-Length: 0' \
    -H 'anthropic-version: 2026-10-21' \
    -H 'anthropic-beta: managed-agents-2026-04-01' \
    -H "Authorization: Bearer $ANTHROPIC_API_KEY"
```

Tomasz swaps in his own agent's ID before running it.